**Q: Our Java cleanup job deletes old Admin API keys. I wrote it when the SDK gained Admin key management, so that should keep working after upgrades, right?**

No. Version 3.26.0 of the Anthropic Java SDK (2026-12-21) removed the endpoint that deletes Admin API keys, so a job built on that call won't carry over to 3.26.0 or later.

You're remembering version 3.22.0 (2026-12-14), which added reading, updating and deleting Admin API keys. That release also added listing Admin API keys, filtering the API key list by type and principal, and a `key_type` field. The removal in 3.26.0 named the delete endpoint, which had been added only a week before.